**A bucket in a region without External Storage**

The Claude API's External Storage beta, which lets an organization register a bucket in its own AWS or Google Cloud account, is not available in every region. The bucket's region goes in `provider_config.region` of the body sent to `POST /v1/organizations/external_storage` with the `efs-2026-10-01` beta header. Should that region be one where the feature isn't available, the registration is refused with HTTP 400, and the response body carries the code `unsupported_region` in `error.details.error_code`.